**Which MCP security topics apply to what you build**

What you build decides which Model Context Protocol (MCP) security topics deserve your attention first. Someone writing an MCP client should study three of them: Mix-Up Attacks, OAuth Authorization URL Validation, and Server-Side Request Forgery. Someone writing a server should check whether any of its tools return state handles, because in that case the relevant topic is State Handle Hijacking.